With two conversations showing next to each other in Claude Desktop, a data engineer notices that one half looks faded, and he wants to swap what that half displays. He is in split view, the Code tab layout that places two sessions (independent conversations with Claude) side by side.

The faded look marks focus. Whichever pane he opened or clicked most recently has focus, and the other one is dimmed. Changing the session in a pane takes two clicks: one inside that pane to focus it, then one on the session he wants in the sidebar.

When he is done comparing, he can take the focused session out of split view with **Cmd+Ctrl+W** on macOS or **Ctrl+Alt+W** on Windows. He should click the pane he wants gone first, since the shortcut acts on the focused session.